Getting a slot at office hours meant signing up ahead of time, whereas an attendee could simply drop by for a demo in the gaps between sessions. Both were available for the entire day, next to a program of Founder stage and Builder stage talks plus a workshop. That was how the day was organized at Code w/ Claude 2026 Tokyo.